**`TURN1`, `TURN2`, `EXPECT1` and `EXPECT2`**

In Claude Code's example test script for self-hosted environments (public beta, Team and Enterprise plans), `TURN1` and `TURN2` are the prompts sent to Claude, and `EXPECT1` and `EXPECT2` are the sentinel phrases that must appear in the replies.

```bash
TURN1="e2e-probe-$(date +%s)-$$: say exactly 'ok: custom tools are reachable' and nothing else"
EXPECT1="ok: custom tools are reachable"
TURN2="e2e-probe-followup-$(date +%s): say exactly 'ok: follow-up delivered' and nothing else"
EXPECT2="ok: follow-up delivered"
```

Replace all four with whatever exercises your own setup. One option is to ask Claude to run one of your custom MCP tools and assert on its output.